**Q: I'm new to this, so forgive me if it's obvious. I group Claude Code errors and refusals by effort level, and a chunk of them have nothing there. Did I misconfigure something?**

An empty value can be expected. On Claude Code's OpenTelemetry events `claude_code.api_error` (failed API requests) and `claude_code.api_refusal` (requests that returned `stop_reason: "refusal"`), the `effort` attribute records the effort level applied to that request.

Claude Code doesn't always send an effort level. One case is a request to a model that doesn't support effort. When none was sent, the attribute is absent from the event altogether. Give those events their own bucket, and check their `model` attribute to see which model the request used.